`src/agent.ts` in the Slack × Claude Managed Agents bridge (in the GitHub repository anthropics/claude-quickstarts) wraps each incoming Slack message in `<slack_message>` tags, and the agent's system prompt says that tagged text is data. The wrapping exists because message text is untrusted input: the prompt is whatever a Slack user typed. The agent has the full toolset (`bash`, web fetch) with `always_allow`, runs in a sandbox with unrestricted egress, and nobody approves a step. According to the bridge's setup guide, tagging lowers the odds that an injected instruction is followed but does not remove them.